The early reachability audit of the attack-surface-analysis skill, part of the Claude Security plugin for Claude Code, stores its evidence in two places. Each finding's record is kept under findings/, and every other item's trace is kept in inventory.md, so every claim can be checked against its trace. A trace is the recorded code path from an entry point to the item. Both are written in the layout that SKILL.md gives, and the report is delivered as the final message, where it stands alone.